**The On-Call Kit's rule for wrong diagnoses**

Anthropic's On-Call Kit (anthropics/oncall-kit) has one rule running through everything: "when a diagnosis is wrong, fix the playbook that produced it, not just the answer." The kit separates two cases. One-off misses get corrected in the thread, while a repeated miss means a playbook file needs amending. The kit credits the idea to the migration kit, anthropics/code-migration-kit-with-claude-code.